**Q: How long did it take League to get Claude Enterprise out to everyone, and how did it handle patient data?**

Access took a weekend. Anthropic's case study reports that League signed its Claude Enterprise agreement on a Friday and had the whole company live by Monday. The security foundation for company-wide AI access took longer. Signy Roland, League's AVP of AI Transformation, said "it took us less than a quarter to stand up all of the security things we needed to become AI-native." Patient data at League is kept in a separate environment that Claude does not have access to. League also placed strict limits on what agents could do as controls were put in place.